**One file for the assessment, one for audit**

Someone auditing a prior authorization review needs a detailed justification of medical necessity, and the Prior Authorization Review skill (anthropics/healthcare) supplies it as the Markdown file `outputs/audit_justification.md`. The assessment itself is consolidated separately in JSON at `waypoints/assessment.json`. These two files are the outputs created by the skill's first subskill, which is named Intake & Assessment.